An app logging the events of a streamed Claude Messages API reply needs to know when the stream is over. If the log's final entry is `content_block_stop`, only a single content block (one kind of content, such as text) has closed. A separate event, always last in the sequence, signals that everything Claude sent has been received. That same event also closes a reply that was cut off at the request's `max_tokens` length limit, so it marks the end of the stream rather than a complete answer. Its name is `message_stop`.